When drafting a first prompt for a data-analysis task on the Claude API, a developer may be tempted to tell Claude to reason through the problem one step at a time. With thinking in use, that job is already being done before Claude answers. The first draft should therefore leave out the familiar instruction "think step by step" and rely on the thinking feature instead.